**I just set up the Brand Voice plugin from Tribe AI in Claude Cowork, and our guidelines list a bunch of personality traits. I figured the goal was to get every one of them showing strongly in every sentence. Is that how it's supposed to work?**

No. The plugin's brand-voice-enforcement skill treats that as a mistake, which it calls applying all voice attributes at maximum intensity. Voice attributes are the traits in a brand's "We Are / We Are Not" table, such as confident or direct in the skill's illustrative example. The skill says "Not every attribute needs to shine in every sentence" and advises letting 2-3 attributes lead for the content type. Its cold outreach example leads with three: confident, direct and approachable.